After clicking "Add" for a Custom Connector in Claude, a user may be sent to a third-party provider or shown a form inside Claude. What is asked for depends on the remote MCP (Model Context Protocol) server, with OAuth, API keys and username/password combinations being the common methods. Claude sets up its secure connection to the server when this step finishes. The step is authentication, which most, though not all, remote MCP servers require.